Tomás already knows the search he types to find his boss's Monday emails: sender, subject, and how recent. Now he is building a one-click chat task in the email-agent demo from the anthropics/claude-agent-sdk-demos repository and wants his code to run the same kind of search.

Those tasks are called actions, and each has a TypeScript `handler` that receives a `context` object. The handler finds mail with `context.emailAPI.searchWithGmailQuery(query)`, which accepts a Gmail-style query string. The example template that summarizes CEO updates takes a number of weeks and multiplies it by 7 to express the window in days:

```typescript
const query = `from:sarah.chen@company.com subject:"Weekly Update" newer_than:${weeksBack * 7}d`;
const emails = await context.emailAPI.searchWithGmailQuery(query);
```

With `weeksBack` at 4, the query ends in `newer_than:28d`. The address `sarah.chen@company.com` is an assumed example, hard-coded into the template, so Tomás replaces it with his own boss's address.